A data analyst spends most mornings writing database queries and cleaning the same files, while the tester at the next desk is always behind on release checks. Both ask their engineering director whether AI has helped technical staff at a financial firm.

Anthropic's case study on IG Group describes exactly these uses of Claude for Work. In technical departments, Claude assists with coding and query generation. IG Group's analysts use it to write SQL queries and to automate routine data processing tasks. Technical teams use it for quality assurance (QA), the testing of software before release, and IG Group's development teams reported that Claude helps expedite QA processes "to an unprecedented speed." The case study also says IG Group's analytics team saves about 70 hours weekly through AI-assisted workflows, time that goes to higher-value analysis.